**Running a task and teaching a codebase in Claude Code**

Anthropic's Claude Code specialist team offers newcomers a hands-on introduction called "Claude Code: Foundations." The webinar lasts one hour, can be watched on demand, and uses live demos run against a real service. Its first two topics address different questions: how Claude Code takes on a task, and how it learns the way a particular codebase works.

The first question is answered through the agentic loop, which consists of four steps: read, plan, act, observe. In the webinar, a user reaches that loop by installing the CLI (the command-line interface) and pointing it at a real repo. The loop is then run on a live bug, which serves as Claude Code's first task.

The second question is answered through several tools with separate roles. One is claude.md, which acts as the briefing for the project. Two commands, `/init` and `/clear`, are used to manage context. Skills, plugins and sub-agents carry a team's standards and best practices in encoded form.

**Review questions**

*What are the four steps of the agentic loop, in order?* They are read, plan, act and observe.

*What serves as the project briefing for Claude Code?* The webinar gives that role to claude.md.

*Which commands manage context?* The webinar names `/init` and `/clear`.

*Where do a team's standards and best practices get encoded?* They are encoded in skills, plugins and sub-agents.